Marcus, a data engineer, would like Claude to know his team, his languages and how his company releases code without his explaining it. Anthropic's knowledge-work engineering plugin (`anthropics/knowledge-work-plugins`) is personalized through a local settings file at `engineering/.claude/settings.local.json`. He creates it from the plugin's example and swaps in his own values:

```json
{
  "name": "Your Name",
  "title": "Software Engineer",
  "team": "Your Team",
  "company": "Your Company",
  "techStack": ["Python", "TypeScript", "PostgreSQL", "AWS"],
  "defaultBranch": "main",
  "deployProcess": "canary"
}
```

The example fields are `name`, `title`, `team`, `company`, `techStack`, `defaultBranch` and `deployProcess`. The file is optional: his colleague skips it, and because nothing is configured, the plugin asks her for this information interactively.